**Did Notion just go with Claude without comparing it to other models? I've always suspected these choices are made on reputation.**

No, Notion compared options. According to Anthropic's case study, when Notion evaluated models for its AI features, the team of co-founder Simon Last tested multiple providers. It found Claude Opus consistently ahead on the three criteria that mattered most to Notion: reasoning, instruction-following and tone. Last said model quality stood out especially as Notion wanted to expand to one-click skills, "where certain tasks like writing and editing were better served by Anthropic's models." His summary of the evaluation was: "Ultimately, we found Claude to be the best across the board."